A missing workspace ID on an Admin API key object should not be read as "default workspace" under Claude API version `2026-10-21`. Keys in the default workspace report an ID just as keys in other workspaces do. The keys that come back without one are those scoped to the organization. That version removed the `workspace_id` field from API keys, and the ID is found in `scope.workspace_id` instead.